To find out which MCP servers people in an organization actually connect to in Claude Code, an administrator can rely on telemetry. Configure OpenTelemetry export, have tool events and the cost and token counters carry MCP server and tool names, then aggregate those names in the collector. The switch that adds the names is `OTEL_LOG_TOOL_DETAILS`, set to `1`.